# Consent Overlay Versus Delivered Schedule in the material-contract-schedule Skill

The material-contract-schedule skill belongs to the corporate-legal plugin in the GitHub repository anthropics/claude-for-legal. It has Claude build the disclosure schedule of Material Contracts that a purchase agreement (PA) requires. Step 5 of its workflow adds a second document, the consent tracking overlay. The skill treats the two documents differently.

| | Consent tracking overlay | Delivered schedule |
|---|---|---|
| Purpose | Records which scheduled contracts require consent | Lists the Material Contracts under the PA's definition |
| Standing | Internal, kept outside the schedule | Exhibit to the executed PA |
| Privilege, according to the skill | Inherited from the diligence materials | None, because it is a deal document |
| Handling | Distribution beyond the privilege circle can waive privilege | Internal annotations are stripped before delivery |

**The overlay.** Its template is a table with six columns: Schedule #, Counterparty, Consent required, Status, Owner and Due. The contents feed closing-checklist. Because the overlay is derived from privileged diligence materials, the skill says it takes on their privilege and confidentiality status.

**The schedule.** Its status depends on timing. A working draft that has not yet been delivered is treated like the overlay: it comes from privileged diligence materials, inherits their status, and carries the same risk of waiver if it travels outside the privilege circle. Once the schedule is delivered as an exhibit to the executed PA, the skill describes it as a deal document that is not privileged. The skill pairs that statement with an instruction to remove any internal annotations before delivery.